**What `ok: false` does in a Claude Code agent hook**

An agent hook (`type: "agent"`, experimental and subject to change) that returns `ok: false` is handled by Claude Code the way a prompt hook with `continueOnBlock: true` would be handled on the same event. On `PreToolUse` and `PostToolUse`, that means the turn continues instead of ending. The `continueOnBlock` setting, which makes a prompt hook pass its `reason` back to Claude so work can go on, doesn't exist as a field on agent hooks. Command hooks are preferred for production workflows.